**Making CI the authority on what members run**

*Admins sometimes pick plugin versions in claude.ai. How do I keep my pipeline in charge of an organization-owned Claude Enterprise plugin?*

On every run, call `POST /v1/organizations/plugins/{plugin_id}` with `served_version_id` set to the version you want, including runs where that version is already served. The Plugins API has no field showing where the pin was last set, so you cannot detect an admin's choice and skip the call safely. Each successful request sets the pin through the API again and cancels any wait, meaning a version pending its content scan. Under an API-set pin, versions an administrator saves in claude.ai are stored unserved until someone chooses them.

Treat a pin set through the API before November 8, 2026, as set in claude.ai until such a request replaces it.